**How long is the up-front "can I trust this eval" check good for when hill-climbing a Claude app?**

It vouches for the starting point only. Hill-climbing means repeatedly changing a Claude-powered app and re-running a fixed eval, and a check that the eval is trustworthy is a hard prerequisite before the loop begins. Passing it doesn't rule out grader problems confined to a single feature, which can surface rounds later. A rubric can be slightly off for one feature, or a canonical (reference) answer can go stale. The symptom is a feature whose score stays put whatever content you add, so keep the grader on your list of suspects for the whole run, and re-read a failure group's rubric once three rounds of correct-looking content have failed to move it.